`model_context_window_exceeded` is the stop reason that Claude Opus 5.6 returns when a response fills the context window. Code migrating from Claude Opus 4.1 should add handling for it. In the Python SDK, read the value from the response's `stop_reason`:

```python
response = client.messages.create(...)

if response.stop_reason == "model_context_window_exceeded":
    # Handle context window limit appropriately
    pass
```